An animation studio is halfway through a rollout. Its IT lead, Farah, has switched the pilot group's Claude Desktop over to programs installed centrally on the render host, while the other artists' machines get the policy next week. A pilot user asks whether he can already clear the old Claude files from his home directory.

Farah tells him to wait. The files are the copies that Claude Desktop put in `~/.claude/remote/srv/` and `~/.claude/remote/ccd-cli/` for SSH remote sessions before `sshHostProgramsPreinstalled` was turned on. They should be removed only when both of these conditions hold:

* Every device that connects to that host has `sshHostProgramsPreinstalled` on.
* No work still runs from those copies.

She verifies the key on each device, not only the pilots, by finding `two programs preinstalled on SSH hosts` in its `ssh.log`. After that, each SSH user removes their own copies, and nobody deletes them as root.